A hospital librarian supports a team that is forecasting a trial's outcome. She hears that the agents can ask for papers during a run, and she wants to know whether those requests get sent to someone or whether she has to look for them herself.

In the Clinical Trial Forecast skill from the anthropics/life-sciences repository, which works from source files that the person supplies, the requests are not sent anywhere. A helper agent that wants a paper puts the request in the `paper_requests` field, as the prompts tell it to. The run then lists the requests in its closing note instead of sending them. The librarian should expect no message to reach her, a publisher or anyone else from the run. To learn which papers were asked for, she reads the closing note.